Priya is an instructional designer who supports a business school. She pastes syllabi into a chatbot and asks for quiz questions, but the results feel disconnected from one another, and she hides the practice from students because she is unsure it sets a good example. Her dean wants the whole team to do better.

Teaching AI Fluency on Claude Academy is aimed at faculty, instructional designers, and educational leaders, so it suits Priya, the lecturers she supports, and the dean. Participants apply the 4D AI Fluency Framework to their own teaching practice. They learn to use AI as a thinking partner to enhance course design, create coherent learning materials, and develop authentic assessments. The course has them do this while modeling responsible AI collaboration for their students, which addresses Priya's worry about the example she sets.